A wedding photographer asks Claude what he will owe in quarterly payments for a year other than 2025. The method for working it out still holds, but the numbers that feed it change annually.

Every rate, bracket, wage base and due date in `calculation-assumptions.md`, the reference file of the tax-season-organizer skill in Anthropic's Small Business plugin, is a 2025 tax-year figure. As the file puts it, "The math does not go stale; the numbers do." For another year, Claude is told not to quietly reuse the 2025 figures and not to invent replacements. It should say in the output that the bracket, wage base and due dates it used are from 2025 and change every year. It then offers the photographer two options: supply the current numbers, or treat the result as a rough shape and let his accountant put the real figures in.